Having no rules to enforce does not rule out Inference hooks. A developer at a Claude Enterprise organization (the only kind that can use the feature) may simply need a live copy of conversation transcripts. Anthropic already delivers each governed request's transcript to the organization's AI security server and waits for an allow or deny verdict. The developer can write that server to skip inspection, return `{"action": "allow"}` in every case, and save the frame, meaning the delivered payload, after replying. This design is known as an always-allow server.